Never execute tools from a turn that was refused: any tool call in it may have stopped partway through its arguments. In TypeScript code that streams through `client.beta.messages.toolRunner`, the beta tool runner of the Claude SDK, the response is a plain `break` from the loop that iterates the runner, whether or not the turn contains a `tool_use` block. The condition that detects the case compares the message's `stop_reason` with `"refusal"`.

```typescript
const message = await messageStream.finalMessage(); // one turn of the runner
if (message.stop_reason === "refusal") break;
```